**Q: Our payroll lives in Gusto. Is there any way to get Claude to look at that data directly?**

Yes. Gusto is listed as a plugin in the Claude marketplace on claude.com, at claude.com/marketplace/plugins/gusto, under the tagline "Query and analyze your Gusto data." The plugin connects Claude to your Gusto account so that you can query and analyze your payroll and people data. Both kinds of data appear in its list of tools: `list_payrolls` is on the payroll side, for example, and `list_employees` is on the people side. The listing page carries an "Add to Claude" button.